**Does an `effort` sweep carry over between Claude model tiers?** *I tuned it carefully last month and would love not to repeat the runs on the lower tier we're moving to.*

Plan on repeating them. Dropping a model tier to save on Claude API cost comes paired with a fresh `effort` sweep on the new model, meaning you run your eval at several settings and compare results.

Both the tier change and any `effort` reduction are direct capability trades, so move one notch at a time and check the eval after each step. Read pass rate and cost per task together, and repeat trials so that a one-case swing doesn't decide the outcome. A setting that saves money but gives back accuracy should be reverted.